**Q: If Claude Desktop signs people in to a managed MCP server automatically, could it pick the wrong account, or reconnect a server that someone deliberately turned off?**

Claude Desktop (20.10192.0 or later) has a rule for each case, under both no-click switches, **Auto-connect** and **Auto-connect with your identity provider**. It keeps the sign-in only if the account carries the user name or email address of the person signed in to Claude Desktop. It also doesn't sign a user in to a server that the user disconnected or switched off.

The account check has one exception. **Auto-connect**, the Windows-account switch, skips it where Claude Desktop doesn't know who the user is, for example because the organization uses an API key, a credential helper, or AWS sign-in for the model provider.